**Where do the review crew's commands and tests execute? And can I just use a default Docker container on my Mac?**

The pull request review crew in claude-quickstarts uses `bubblewrap`, which you install from your package manager, as its sandbox. Every command an agent runs, and every test the crew's code runs, goes inside bubblewrap with no network and no key.

A default Docker container won't work for this. On a Mac you need either a Linux virtual machine or a container where bubblewrap can make user namespaces, and Docker's default profile blocks those.